**My instinct is to fetch the history first and subscribe second. Why is that backwards for workflow run threads in Claude Managed Agents?**

Two behaviors of this beta API work against that order. A thread's stream doesn't replay past events, and the event list of a run's thread can be empty just after `session.thread_created`, because the server writes the thread's first event after that announcement. List first, and an event written before you connect is in neither result.

So open the stream, then list, then skip every streamed event whose `id` the list already returned. With the Python SDK:

```python
with client.beta.sessions.threads.events.stream(
    thread.id,
    session_id=session.id,
) as stream:
    seen = set()
    for event in client.beta.sessions.threads.events.list(
        thread.id,
        session_id=session.id,
    ):
        seen.add(event.id)
        print(event.type)
    for event in stream:
        if event.id in seen:
            continue
        print(event.type)
```